Sending a fallback credit token with a Claude Messages API request rules out asking the API, in that same request, to retry a refusal on another model. Batch processing rules it out too, and so does the client-side fallback middleware, which belongs to the approach where the SDK does the retrying. All three conflict with the `fallbacks` field, the setting behind the beta feature named server-side fallback.